A brand that wants to look at its listings, competitors or seller profiles from within Claude has five relevant tool names to know. One concerns competitors (`get_competitor_overview`), one concerns profiles (`get_brand_seller_profiles`), and three concern listings (`get_listing_score`, `get_listing_details`, `compare_listings`). All are part of the Helium 10 plugin in the Claude marketplace, which lower-tier Helium 10 accounts below Diamond cannot use.